A log-fetching tool might return thousands of lines when Claude needs only the few that mention an error. Trimming that result before it reaches the context window is one reason to let a script make the tool calls, and a long chain of sequential calls is the other. On the Claude API, this approach is named programmatic tool calling (PTC). The bulky intermediate data stays inside the running code, so the tokens spent grow with the script's final output only.